A help desk lead supports two subsidiaries that both use Claude's desktop app. One uses it in the ordinary way, and the other sends requests to its own cloud provider. He is writing troubleshooting notes on where the interface loads from and where settings live.

The first subsidiary runs standard Claude Desktop. It loads its web application from claude.ai, uses the Anthropic API for model inference, and is configured in the admin console at claude.ai.

The second runs Claude Desktop on third-party (3P), where inference goes to a provider endpoint that the organization configures, or to the Anthropic API. Here the web application is bundled inside the desktop app. Configuration comes from OS-native configuration (either managed by device management, known as MDM, or set per user), from a bootstrap server, or from the claude.ai admin console. His notes should record which of these the second subsidiary chose.